**Q: Below-level social studies worksheets in `k12-lesson-differentiation`: what's off limits?**

A: Rule R4 in the social studies reference of this Anthropic skill lists five failure modes to avoid for below-level students. Single-cause simplification reduces complex historical causation to one factor, which undermines the disciplinary thinking the standard requires. Answer-embedded questions reveal the historical interpretation in the question itself. Fill-in-the-blank narratives have students only insert pre-given facts. Presentism framing simplifies historical context by using modern values without scaffolding that context. The fifth is multiple-choice sourcing when the standard requires open analysis or argument; sourcing means asking who produced a document, why, and under what conditions.